**Before I send a patch to Anthropic's C# SDK, what license will my code end up under?**

It will be under the Apache License, Version 2.0. The CONTRIBUTING.md file of the anthropics/anthropic-sdk-csharp repository puts it this way: "By contributing to this repository, you agree that your contributions are licensed under the Apache License, Version 2.0". As worded, the act of contributing is what constitutes your agreement. The guide refers to the repository's LICENSE file for the terms, so read that file before submitting. The README names the same license, Apache License, Version 2.0, for the Anthropic SDK for C# project itself.